`slack_search_channels` and `slack_search_users` are Slack lookup tools listed in the slack-search skill, which ships with the partner-built Slack plugin in the anthropics/knowledge-work-plugins repository on GitHub. The skill says `slack_search_channels` is used for finding channels, matching on a channel's name or its description. It says `slack_search_users` is used for finding people, and the attributes it names for that lookup are name, email and role.